# Troubleshooting: an `@claude review` comment seems to do nothing

**Applies to:** GitHub repositories where a Claude organization has turned on the managed Code Review service.

**First, confirm the symptom.** An accepted request creates a **Claude Code Review** check run titled **Code review queued...**, and the title becomes **Code review in progress...** once the review begins. If you see either, the command worked. When a review is already running on the latest commit, let it finish before asking for another.

**If no check run appears, go through these causes:**

1. *Wrong place.* The command has to be a new top-level pull request comment. An inline comment on a diff line and the body of a review are both ignored.
2. *Edited comment.* Adding the command to an earlier comment doesn't count. Post a fresh one.
3. *Position.* The whole command belongs on one line at the very start of the comment. Text may come after it, and upper or lower case makes no difference.
4. *Permission.* You need write, maintain or admin permission on the repository, which Claude verifies with GitHub for each commenter.
5. *Bot author.* Comments from bots don't start reviews.
6. *Pull request state.* It must be open.

**If the wrong thing happened:** a misspelled `always` or `stop`, or one placed on a later line, turns the comment into a plain `@claude review`. A single review then starts, with no change to push-triggered reviews. This comment has that problem:

```text
@claude review
always
```

Write `@claude review always` on one line.

**If you expected an automatic review:** drafts and pull requests from forks are skipped by automatic reviews. Request those with a comment command. The same conditions apply, and for a fork you need write access to the base repository.